**Troubleshooting entry: web tools fail in self-hosted Claude Managed Agents**

Web tool problems on a self-hosted Claude Managed Agents server show up at two different moments, and the moment tells you where to look.

*Symptom: a `400` error when you save an agent or start a session with it.* The agent's web tool configuration conflicts with the `web_tools` settings on your server. The error keeps coming until the two agree, and you can change either side. Read the last part of the message to find the cause:

- An ending such as `web_search is turned off` means that web tools are off on the server. Turn them on there, or put `"enabled": false` in the agent's entry for the tool that the message names.
- A message that names a domain that isn't allowed, or a maximum content size, means that the agent asks for more than the server permits. Edit the agent so that it fits inside the server's limits on what agents can read.

*Symptom: the session runs, but `web_fetch` refuses a URL.* Look at the error that the tool returns. The value `url_not_in_prior_context` reflects a rule of the tool: it fetches only URLs that come from certain sources. Have your client put the URL in a user message.

*Symptom: the URL was sent in a user message and the fetch still fails.* Find out whether the page redirects to a different site. When it does, send the address where the redirect ends in place of the original one.